**Q: We keep both ordinary datasets and master data in IDMC. My assumption was that the Informatica Data Exploration plugin only handles MDM lookups, so it wouldn't help with regular datasets. True?**

No, it covers both. According to its Claude marketplace listing, the Informatica Data Exploration MCP server gives AI agents direct access to three things across Informatica's IDMC: dataset contents, column-level insights, and MDM (master data management) golden-record queries. The first two concern datasets, so an agent can examine what a dataset holds and get insights about its individual columns. The third concerns mastered entities, whose golden records the agent can query. All of this access comes through Informatica's CLAIRE data-exploration agent, which the server wraps.